A retail analytics company runs dozens of services under one identity provider, including staging jobs and a reporting worker. Only the production integration should be able to act as its Claude Platform OAuth app, and a developer wonders whether the others are excluded automatically.

What excludes them is the app's client authentication settings. In Claude Platform OAuth, which is a beta service, an app can prove its identity with a client assertion, a JWT issued by the developer's identity provider. `auth.claude.com` accepts any JWT from that provider that matches the app's subject pattern and claim conditions. If a staging job's token fits a loose pattern, it qualifies too.

He should narrow both settings until only the intended back end fits, for instance a service whose `sub` is `workload:prod:claude-integration-backend`.